A data engineer at a sports ticketing company joins two warehouse tables on `organization_id`: one of Claude settings, one of activity events. The join returns zero rows, although both tables describe the same organizations.

The field has one name but two formats in the Compliance API. In the effective organization settings response (`GET /v1/compliance/organizations/{org_uuid}/settings`), the top-level `organization_id` is a bare UUID, such as `91012d09-e48b-438e-a489-1bebfd8fa6f9`. It equals the `uuid` field returned by `GET /v1/compliance/organizations`. On Activity Feed, chat and project records, `organization_id` holds a form prefixed with `org_` instead.

To attach organization names to settings, she matches the settings `organization_id` against `uuid` in the organizations list. She also keeps the two formats in separate columns, so that nobody compares the bare UUID directly with the `org_`-prefixed value again.